**Keeping a Board Narrative Coherent: Corporate Finance at Anthropic**

On May 22, 2026, Anthropic published "How Anthropic's finance team uses Claude to shape the narrative behind the numbers," written by Alice Fong of its corporate finance and strategy team. Fong describes using Claude to maintain a single coherent financial narrative for the CFO and board, and to free up 10 to 20 hours a week for higher-impact work.

Fong, who joined the team in March 2025, places corporate finance at the center of the finance organization. The other finance teams partner directly with the business, as go-to-market finance does with sales, and what they learn flows back to corporate finance. Her team turns it into the story that the CFO and board need: how revenue performed, what is happening to margins, how cash is being deployed, and what all of it means for the rest of the year.

The quarterly board deck shows why that story is hard to hold together. By Fong's account, the numbers keep being refreshed up to the morning the deck goes out, while partners update their own slides at the same time. Each change raises the same questions again. Does the commentary on slide 4 still reconcile with the figure on slide 17? Did someone introduce a metric without defining it?

Fong now gives the file to Claude Cowork with two requests. The first is to validate that every number and claim reconciles to a single source of truth. The second is to read the narrative the way a board member would, flagging places where it contradicts itself or assumes context the reader doesn't have. She says Claude catches things she would otherwise miss, and that it does so every time the numbers move. In her words, Claude "holds the integrity layer underneath the work, so my time goes to the narrative on top."